A magazine editor, Ruth, wants to read the feedback left on a draft, add her own note, and answer a writer's question in its thread. The notion-api skill in the claude-tag-plugins repository describes two Notion API comment endpoints. `GET /comments` lists comments on a block; its `block_id` param is required, and `start_cursor` and `page_size` handle paging. `POST /comments` creates a comment, and its body depends on where the comment goes:

```
{parent:{page_id}, rich_text}      # comment on a page
{discussion_id, rich_text}         # reply to a thread
```

Ruth uses the first form for her note on the draft and the second for her answer to the writer. In both, `rich_text` carries the words. Creating a comment requires the "comment" capability.